Rosa supports a product team that works partly in the desktop app. On one machine she finds Claude Code transcripts older than the configured retention period, yet the telemetry number for files that failed to delete reads zero. She suspects the metric is wrong.

Claude Code may have kept those transcripts on purpose. Its `claude_code.retention_sweep` OpenTelemetry event, logged for each run of the sweep that deletes data older than `cleanupPeriodDays`, has an attribute named `transcripts_exempted_desktop`. It counts transcripts past the retention period that the sweep left in place under the Claude Desktop and Cowork rule.

Exempted transcripts don't count toward `files_past_cutoff`, the attribute for old files the sweep failed to delete, which would explain the zero. The event itself needs Claude Code v2.1.227 or later, but `transcripts_exempted_desktop` requires v2.1.248 or later.